Every month Arjun, a finance analyst at an agency, asks which client's work drove the Claude bill. The developer helping him keeps a spreadsheet that maps claude.ai Projects to clients and splits the totals by hand.

Version 2.21.0 of the Anthropic Go SDK (anthropic-sdk-go), released on 2026-12-10, offered a more direct route. It added support for Project tags in the Admin API. It also added filtering and grouping by claude.ai Project, and by Project tag, to the usage and cost reports. With 2.21.0 or later, the developer's Go job can group a cost report by Project for a per-Project view, or by Project tag when a client's Projects share a tag. The release separately added `delivery_health.traces` to beta telemetry destinations.